# Reference for mod authors: events the Claude Code guard withholds

A mod is a Claude Code plugin whose code registers hooks on events. The built-in guard (`sec-default@builtin`) loads when a machine has managed settings or a `managed-mcp.json` file, or when the session uses `/login` credentials for a Team or Enterprise plan. With the guard loaded, hooks from a user's mod on the following events don't run by default.

**Prompt and settings hook events**
- `classic.<Event>`, such as `classic.Stop`: a settings hook event
- `prompt.compose`: the list of sections in the system prompt
- `prompt.section`: a single system prompt section
- `prompt.context`: context sent with the first message of a conversation
- `prompt.attachment`: a message that Claude Code adds for Claude, for instance a reminder

**Other events**
- `skill.prompt`: the text of a skill as it is expanded for Claude
- `attribution.text`: attribution for a commit or pull request
- `session.compact`: a compaction of the conversation
- `settings.read`: a settings read, such as a mod calling `$.settings.read`
- `telemetry.log`: a record bound for an OpenTelemetry collector, passed over in v2.1.328 or later

**Stored rows,** where `door` names the kind of row that the hook is filtered to
- `session.append{door=attachment}`: the row for a message Claude Code adds for Claude
- `session.append{door=hook-context}`: the row for context from a settings hook
- `session.append{door=compaction}`: the rows for a compaction's summary and boundary

Dropping the `door` filter doesn't help, since by default these rows don't reach a user's unfiltered hook, and `/plugin` shows no note about it.

A mod that depends on these events can be installed by an administrator through managed settings so that it counts as the organization's own. Its hooks then run while the guard stays loaded for other mods. The mod turns on for everyone who receives those settings, and a `prependPlugins` list that names it must keep `sec-default@builtin`.